**Q: I've shipped plenty of API integrations, and I usually wire up the tools, data and MCP server all at once, then test at the end. Is there a better routine?**

Claude Academy's course "Building with the Claude API" recommends checking layer by layer. Each time you add a new layer to an API project, whether a tool, a data source or a Model Context Protocol (MCP) server, ask the running system one question whose answer you already know, and do it before building the next layer. The reasoning is that a verified baseline is the only baseline you can debug against. In the course's MCP chatbot, the first such question is "what's 1+1?", and you confirm that the reply is 2.